Before every call to Claude, a job-board backend runs a hand-written function that strips length limits and number ranges from its posting schema, because structured outputs (JSON responses that follow a schema you supply) support only a subset of JSON Schema.

Most Claude SDK helpers for structured outputs already do this work. When a schema uses unsupported features, the helper:

1. Removes unsupported constraints such as `minimum`, `maximum`, `minLength` and `maxLength`.
2. Adds each removed constraint to the field's description.
3. Adds `additionalProperties: false` to all objects.
4. Filters string formats down to the supported list only.

With such a helper, the job board can pass its full schema and retire the cleanup function. The Java SDK is the exception: it doesn't transform schemas, and its local schema validation rejects unsupported constraints.